The Risks and mitigations table is Section 8 of the default AI impact assessment template in the aia-generation skill (ai-governance-legal plugin, anthropics/claude-for-legal). Each row gives a risk, its likelihood and impact (L/M/H), a specific mitigation control, a status of Done, Planned or Gap, and an owner:

```markdown
| # | Risk | Likelihood | Impact | Mitigation | Status | Owner |
```

A residual-risk assessment follows the table. Risks must be tied to the specific design, so a generic entry like "AI hallucination" does not qualify.